# Glossary: The Five Resources of the Plugins API

The Plugins API for Claude Enterprise organizations has 18 endpoints. All of them sit under one of two roots, `/v1/organizations/plugins` or `/v1/organizations/plugin_marketplaces`, and they are grouped into the five resources defined here.

**Plugin (5 endpoints).** An item in the organization's inventory, addressed by `{plugin_id}`. It can be listed, uploaded, looked up, pointed at a served version, or deleted.

**Plugin version (4 endpoints).** One entry in a plugin's history, found under `/v1/organizations/plugins/{plugin_id}/versions`.

**Installation setting (3 endpoints).** A rule about who can use an organization-owned plugin. It applies either to the whole organization or to one group.
- Read: `GET /v1/organizations/plugins/{plugin_id}/installation_settings`
- Set: `POST /v1/organizations/plugins/{plugin_id}/installation_settings/{target}`
- Remove: `DELETE /v1/organizations/plugins/{plugin_id}/installation_settings/{target}`

**Share (1 endpoint).** A record of who a member has shared their own plugin with, read through `GET /v1/organizations/plugins/{plugin_id}/shares`. No write operation exists. Shares concern a member's own plugin, whereas installation settings concern plugins the organization owns.

**Plugin marketplace (5 endpoints).** A marketplace holds plugins, and a plugin object names its marketplace in `marketplace_id`. `GET /v1/organizations/plugin_marketplaces` is the way to discover a marketplace's ID, and `GET /v1/organizations/plugin_marketplaces/{marketplace_id}` retrieves one marketplace. A `POST` to that same ID path sets the default installation setting for the marketplace's plugins. The last two endpoints check marketplace content ahead of connection. Creating a marketplace, connecting it to a repository, and deleting it all happen in claude.ai, because the API offers none of those operations.